`@zoom/meetingsdk-react-native`, the React Native wrapper for the Zoom Meeting SDK, has prerequisites on each mobile platform. The Meeting SDK React Native setup guide in the partner-built Zoom plugin (GitHub repository anthropics/knowledge-work-plugins) lists them. An Android project should include the Zoom Meeting SDK dependency in gradle along with the required permissions. An iOS project should have its Podfile and framework setup aligned with what the package expects.